**Q: Must my Claude API key be an environment variable for `ant` to see it, or can I hand it over another way? Same question for an auth token.**

Each credential has two inputs in the Anthropic CLI (`ant`). An API key comes from `ANTHROPIC_API_KEY` or from the `--api-key-stdin` flag. An auth token comes from `ANTHROPIC_AUTH_TOKEN` or from `--auth-token-stdin`. The CLI takes the first match in its credential order, and the API key is checked before the auth token, so the key is used when both are present. One exception applies from `ant` 2.17.0: a request made with the `--profile <name>` flag ignores both `ANTHROPIC_API_KEY` and `ANTHROPIC_AUTH_TOKEN`. Setting `ANTHROPIC_PROFILE` doesn't have that effect.